`http://localhost:8088/view` is the viewer page in Agent Battle, Anthropic's workshop in which a Claude Managed Agents agent drives a Minecraft bot. Opened during a run, it shows the bot's first-person camera together with a live diamond counter and the bot's inventory. The README names a second local address, `localhost:3007`, as the fallback.